`openshell-prover` comes with NVIDIA OpenShell and checks that one policy allows nothing that a second policy, called the boundary, does not. It compares two policies and reports nothing about what an agent actually did. The Claude Managed Agents OpenShell demo in anthropics/claude-quickstarts uses it for drift detection: the session and environment IDs are filled into a copy of `policy.yaml`, the sandbox's policy is exported, and the two are checked. `$session`, `$environment` and `$sandbox` hold the session ID, environment ID and sandbox name.

```sh
sed -e "s/SESSION_ID/$session/" -e "s/ENVIRONMENT_ID/$environment/" policy.yaml > boundary.yaml
openshell sandbox get "$sandbox" --policy-only > sandbox.yaml
openshell-prover check sandbox.yaml --boundary boundary.yaml
```